**Q: We're on an Enterprise plan and I have a custom role. While using Claude Science, one connector's approval prompt has no "Always allow" option. Is there a setting I missed in my own account?**

An Owner makes this change for you. For someone with a custom role on an Enterprise plan, when a connector's approval prompt leaves out **Always allow**, the fix is to ask an Owner to set that connector to **Always allow** for the role. The Owner does this in **Organization settings > Roles**, at claude.ai/admin-settings/roles. Tell them which connector you use with Claude Science (beta) and which role you hold.